**Q: Plain "Yes" versus "Yes (qualified)" for a Claude API feature: is the second one a polite way of saying my prompts get stored?**

It isn't. In Anthropic's feature eligibility tables, "Yes (qualified)" means your prompts and Claude's outputs are not stored. What's kept is a bounded technical artifact that the feature needs in order to function. It is retained briefly, and the Details column names it.

Plain "Yes" means the feature is fully eligible under that arrangement. One condition applies to Legacy ZDR (legacy zero data retention). If you call a Covered Model, such as Claude Opus 5.6 or Claude Fable 5.2, which otherwise require 30-day retention, "Yes" holds only when your organization qualifies to use that model under Legacy ZDR.